Nothing unlinked is a possible outcome of posting a refresh token to `https://auth.claude.com/v1/oauth/revoke` in the beta for signing in with Claude. Perhaps the user's sign-in connection (the lasting link to the app) was already over, or perhaps the token falls outside the sign-in revocation rules. For a link that might remain active, the fallbacks are the Claude Console or the user's own unlink on claude.ai. An app tells the outcomes apart by whether an ID such as `ocon_01HV9Z` appears, or the list is empty, in `revoked_connection_ids`.